**What to send back after a click, a capture or a tab switch**

After a click, a brief line of text such as `Clicked element ref_2.` is enough, and a call that produces output returns that output as text. A `text` block is the answer for most calls. Capturing the viewport or magnifying a region requires an `image` block, which applies only to `screenshot` and `zoom`. Opening, listing, switching or closing tabs calls for exactly one `browser_state` block, from `new_tab`, `list_tabs`, `switch_tab` or `close_tab`. Applications follow this mapping when implementing the Claude API's browser use tool, `browser_toolset_20260801`.